**Honestly, I assumed keeping an eye on parallel Claude Code sessions meant typing commands. Is there anything on the desktop for this?**

There is. The Claude Code desktop app supports parallel sessions and offers a desktop view of all your sessions, so commands aren't the only way to see them.

The commands remain useful for particular kinds of work. Running `claude agents` opens agent view, a research preview that shows background sessions, their state, and which need your input. Inside a session, `/tasks` lists what is running in its background, and `/workflows` lists dynamic workflow runs, which are scripts that run many subagents. Whichever view you use, running several sessions at once multiplies token usage.